The `/revise-claude-md` command in Anthropic's claude-md-management plugin ends with Step 5, Apply with Approval. Its instructions to Claude are brief: "Ask if the user wants to apply the changes. Only edit files they approve." This step follows the one in which Claude shows its proposed CLAUDE.md additions, which are drawn from learnings in the current Claude Code session.